**There's both a `card.tsx` and a `brief.ts` in the Chat SDK × Claude Managed Agents quickstart. What's the difference between them?**

They cover the card itself and the formats behind it. In `managed-agents/chat-sdk` in anthropics/claude-quickstarts, `src/card.tsx` defines the "brief ready" JSX card along with its web fallback. A brief is the research analyst's written result on the topic you asked about. `src/brief.ts` defines the shared card and trace formats, meaning what the server writes and what the page renders. A trace is the collapsible record of a turn's tool calls that stays in the transcript. Open `src/card.tsx` for the card and `src/brief.ts` for the formats that both sides share.